Claude Code is used by employees of Millennium, an alternative investment management firm, for three kinds of work: writing software, building products and improving workflows. Anthropic's August 2026 article on its partnership with Millennium adds that this use extends across many of the firm's 340+ investment teams, a statement covering many of those teams rather than all of them.